**Which headers a vault update accepts**

Lucas is writing a thin HTTP wrapper for his agency's tooling and wants a list of the Anthropic-specific headers to expose when someone edits a credential store. He does not want to guess at names or types.

The store in question is a vault, the object in the Claude API's Managed Agents beta that keeps credentials for agents to use during sessions. Edits go through Update a Vault, `POST /v1/vaults/{vault_id}`, which lists three headers, all optional:

- `anthropic-version` is a string.
- `anthropic-beta` is an array of beta names.
- `anthropic-workspace-id` is a string.

Lucas models `anthropic-beta` as a list and the other two as plain text fields. The documented example for Claude Platform on AWS is the one that includes `anthropic-workspace-id`, filled from `$ANTHROPIC_AWS_WORKSPACE_ID`.